The MCP gateway of a bike-share service decodes incoming agent tokens and trusts whatever name is inside. Its maintainer knows this proves nothing and asks how to confirm where a token came from.

Tokens from a self-hosted Claude Managed Agents server are JWTs signed with the operator's key, and the matching public keys are published as a key set under the issuer URL. The gateway gets that set from `<issuer>/.well-known/jwks.json`, for example `https://agents.example.com/.well-known/jwks.json`. One exception applies: when the server sets `jwks_uri`, the key set lives at that URL instead.

From the set, the gateway picks the key whose ID equals `kid` in the token's header and verifies the signature under it, using `RS256` for an RSA key. A request whose signature fails is refused. Passing this check is necessary but not enough, since the token's claims and an access rule for `agent_id` must also hold.